"Is this thing expiring?" asks the product manager of a museum audio-guide service, pointing at the date on the end of `agent-memory-2026-07-22` in a raw HTTP request. Amara Okafor, who wrote the request, had wondered whether it marked a cutoff too.

The date marks a release. Claude API beta feature names, the values placed in the `anthropic-beta` header to turn on experimental features, typically end in `YYYY-MM-DD`, and that date indicates when the beta was released. So `agent-memory-2026-07-22`, the header the Claude API requires on `/v1/memory_stores` endpoints and their sub-resources, points to a release on July 22, 2026.

Amara leaves the string exactly as documented. Beta features may still have breaking changes with notice or be deprecated or removed, and the release notes carry updates to beta features.